`id` is a deprecated field in the response of Remove User (`DELETE /v1/organizations/users/{user_id}`), the beta Claude API endpoint that removes an organization member. It holds the ID of the User, and its value always equals that of `user_id`, the field that code should use instead.

```json
{
  "id": "user_01WxYzAbCdEfGhJkMnPqRsTu",
  "type": "user_deleted",
  "user_id": "user_01WxYzAbCdEfGhJkMnPqRsTu"
}
```